**Why successful tab operations return a single state block**

For calls that open, switch, close or list tabs, the Claude API builds what Claude sees from your structured tab report. It therefore needs one `browser_state` block as the entire `content`, with no text block beside it:

```json
[
  {
    "type": "browser_state",
    "tabs": [
      { "tab_id": "tab-1", "title": "Documentation", "url": "https://example.com/docs", "active": true }
    ]
  }
]
```

Opening a tab additionally requires a single `tab_opened` entry that matches the active tab. Anything else is an `invalid_request_error` for successful `list_tabs`, `switch_tab`, `close_tab`, and `new_tab` results in the browser use tool (`browser_toolset_20260801`).